Grace builds throwaway containers for testing an installer. Her reset step deliberately empties the container's home folder through a quoted shell script, and Claude Code flags it on every run:

```bash
bash -c 'rm -rf ~'
```

Claude Code flags it because `~` is a critical path, one of the directories it protects from `rm` and `rmdir`, and the check reads scripts passed to a shell with `-c`. An environment variable turns off the check on a critical path typed directly in a `-c` script. Grace sets `CLAUDE_CODE_DISABLE_INLINE_SHELL_RM_PROMPT` to `1` in the environment that launches Claude Code:

```bash
export CLAUDE_CODE_DISABLE_INLINE_SHELL_RM_PROMPT=1
claude
```

A removal whose target is only command substitution output has its own switch, `CLAUDE_CODE_DISABLE_SUBSTITUTION_RM_PROMPT=1`, which is also set in the launching environment.